**`cache_control` on a Claude tool definition**

Adding `cache_control` to a tool's schema places a prompt caching breakpoint in the `tools` list of a Claude request. Everything up to that tool gets cached, so marking the last tool covers all of the definitions. In this Python example the first two entries are tool schemas defined elsewhere, and the description and `input_schema` are abbreviated:

```python
tools = [
  add_duration_to_datetime_schema,
  get_current_datetime_schema,
  {
    "name": "set_reminder",
    "description": "Sets a reminder...",
    "input_schema": { ... },
    "cache_control": {"type": "ephemeral"}
  }
]
```

This breakpoint does not cache the system prompt or the messages.